**Q: When I pop a Code tab session out into a separate window, can my mod color the strip along the top?**

Yes. A Claude Code mod can tint the title bar of a session that's open in its own window. Add a six-digit hex color named `bg-title-bar` to both the light and dark colors returned by `makeColors`, the function that builds a theme from a few hex colors.

Check your versions first. The title bar color requires Claude Desktop v19.28495.1 or later. If you use a third-party provider, it requires v19.56994.1 or later. Changing colors with a mod also needs Claude Code v2.1.324 or later in the Code tab.